"n/a — QuickBooks unavailable" is the label that appears in the Cash section when QuickBooks comes back in an unexpected state: not connected, sync pending, or an empty response. Claude is instructed to carry on from there, neither retrying the call nor asking the owner to reconnect. The broader rule is that one failing integration must never hold up the report, so any connector that errors or yields nothing is noted internally and skipped. Both rules belong to the business-pulse skill in Anthropic's small-business plugin.